**How to find the interface for a task in the Zoom Windows Meeting SDK**

The "Singleton Hierarchy: Navigation Guide", part of the partner-built Zoom plugin in Anthropic's knowledge-work-plugins repository, explains that the Zoom Windows Meeting SDK uses a service locator pattern. Objects are not constructed by the developer. Each feature lives in a tree of singletons and is reached by starting from a root service and stepping down. The steps below apply that method.

1. Choose the root. Six of the guide's seven example tasks start at `IMeetingService`. Batch inviting contacts is the exception and starts at `IAuthService`.

2. For the one-step tasks, go straight from `IMeetingService` to the controller. Muting audio uses `IMeetingAudioController`. Starting a live stream uses `IMeetingLiveStreamController`, adding Q&A questions uses `IMeetingQAController`, and enabling interpretation uses `IMeetingInterpretationController`. Those last three controllers are Windows-only.

3. For the two-step tasks, pass through a controller to a helper. To control a remote camera, go from `IMeetingService` to `IMeetingVideoController` and then to `IMeetingCameraHelper`. To create breakout rooms, go from `IMeetingService` to `IMeetingBOController` and then to `IBOCreator`. The breakout room controller has four other Level 3 helpers beside the creator: `IBOAdmin`, `IBOAssistant`, `IBOAttendee` and `IBOData`.

4. For batch contact invitations, take three steps below the root: `IAuthService` to `INotificationServiceHelper`, then `IPresenceHelper`, then `IBatchRequestContactHelper`. The other branch of the auth service, `IDirectShareServiceHelper`, is a leaf, meaning that nothing lies beneath it.